Marek, a contractor, juggles a hobby project on his laptop, a client's code that he wants worked on in the cloud, and a remote server setup that he saved earlier. He notices that pointing Claude at the right code works differently in each case.

In the Code tab of Claude Desktop, the project folder control sits next to the environment selector, in the row under the prompt box. For the hobby project, he clicks it and chooses the folder Claude works in. For the client's code, a cloud session has him select repositories instead of a folder. The remote server is a saved SSH environment, and a saved local or SSH environment already has its folders. To point Claude at different folders there, Marek edits the environment itself.